An in-house lawyer juggling a dozen disputes fears that a new chart will land among another case's files. The litigation-legal plugin's /claim-chart skill, in Anthropic's claude-for-legal repository, tells Claude to confirm the active matter before writing and never to write matter A's chart into matter B's folder.

The destination depends on the setup. When matter workspaces are enabled and a matter is active, the chart goes here:

```
~/.claude/plugins/config/claude-for-legal/litigation-legal/matters/<matter-slug>/claim-charts/
```

Otherwise it goes to the shared folder:

```
~/.claude/plugins/config/claude-for-legal/litigation-legal/claim-charts/
```

Claude is also told to surface the path, so the lawyer sees where the files went, and to append a one-line entry to the matter's `history.md`. If the displayed path names the wrong matter slug, she can catch it right there.